A transit hobbyist's timetable collector lets Claude run a line of script on public route pages, yet every answer comes back empty. The handler pastes the script into a function body and waits for a `return`.

The feature is `javascript_exec`, an optional member of the browser use tool (`browser_toolset_20260801` on the Messages API), enabled with `"configs": {"javascript_exec": {"enabled": true}}`. The model, `claude-sonnet-5-5` in this project, writes an expression such as `document.title` in the `text` input, not a `return` statement. The application evaluates it in the page's context and returns the last expression's value as text.

The code has the page's full privileges, including cookies, storage and same-origin requests. Enable the member only in sessions that hold no credentials, keep the domain allowlist in force, treat the returned value as untrusted input, and log the code Claude emits.